**I assumed the Unblocked plugin only reads my repository, like a smarter code search. Is that right?**

No, its stated scope is wider than the repository. According to its listing on the Claude marketplace, Unblocked reasons across six kinds of material: a team's code, conversations, issues, docs, product systems and production systems. Code is only one of them. The purpose that Unblocked gives for this breadth is that agents, meaning AI tools that carry out development work, "can complete work correctly with less human intervention." Correct work and less human intervention are Unblocked's own claims for the plugin, as written in its marketplace listing.